**Q: Did I understand correctly that new hires on OpusClip's revenue team onboard by cloning a GitHub repo?**

You did. OpusClip's go-to-market team turns its validated processes into Claude Code skills and stores them in a shared GitHub repo, and Anthropic's case study says that repo now doubles as onboarding. New team members clone it on day one and immediately have access to `/renewal-analysis`, `/morning-brief`, `/call-coaching`, and every other workflow the team has built. Each skill includes its own instructions, so the tool teaches the process as it runs it.